**Q: Am I right that Windsor.ai for Search Ads has a separate skill for Google and another for Bing?**

Yes. The `google-ads` skill analyzes and manages Google Ads through Windsor.ai. It is meant for when you ask about your Google Ads performance, for example to pull campaign, ad group or keyword metrics such as cost, impressions and clicks. The `microsoft-ads` skill does the matching job for Microsoft Advertising (Bing Ads): it analyzes and manages that platform through Windsor.ai and pulls live campaign, ad group, keyword or ad metrics when you ask about Microsoft Ads performance. Both skills are part of the Windsor.ai for Search Ads plugin in the Claude marketplace.